Who changed the setting? When a security control is rated `passed` on Monday and `failed` on Friday, the answer might be no one. Results can shift with the configuration untouched, for example because an end date arrived during the week or because Anthropic changed a recommended value. Consider those causes before blaming an administrator's edit for a difference between two responses from the Compliance API's Security posture endpoint, `/v1/compliance/organizations/{organization_id}/security_posture`.